A `shlex`-based allowlist check for the Claude API bash tool splits a command into tokens with Python's `shlex.split`, then tests them against permitted commands and forbidden shell operators. Treat it as a tripwire for obvious mistakes, not as an enforcement boundary. Spaced chaining with `&&`, pipes and redirection are rejected, but an operator attached to a word passes: in `cat data.txt|grep x`, the text `data.txt|grep` remains a single token. The real control is isolation, with the whole session running in a container or a virtual machine.